**Q: If closing dates are missing for most deals, the S&P Global funding-digest table drops the Closed column, correct?**

That's mistaken. In the funding-digest skill of the S&P Global plugin (anthropics/financial-services repository), the Announced and Closed columns are required and must always be present. They use `MMM DD` format, such as "Jan 15", and a date that isn't available is shown as "—". The same "—" fills the cell when a pre-money or post-money valuation is not disclosed.

The Top Deals table lists the 4–6 most notable deals under these columns: Company, Type (Series X), Announced, Closed, Amount ($M), Pre-Money ($M), Post-Money ($M), Lead Investor and Deal Link.